# How to enable Claude's Text Editor Tool in a Python app on Amazon Bedrock

The Text Editor Tool lets Claude request file viewing and editing operations, which the application then carries out. These steps follow the approach of the Claude Academy course on Claude with Amazon Bedrock.

**1. Choose the version string that matches the model.**

```python
# For Claude 4 and later models
text_editor = "text_editor_20250728"

# For earlier Claude models
text_editor = "text_editor_20250124"
```

The remaining steps assume Claude 4 or later, so they use `text_editor_20250728`.

**2. Update the chat function.** The application's chat function, which sends messages to Claude, needs to accept the text editor version string as a parameter and include it in the model configuration.

**3. Write the handler.** With `text_editor_20250728`, Claude's tool use requests arrive under the name `str_replace_based_edit_tool`. The handler checks for that name, reads the `command` field from the tool input, and dispatches on it:

```python
def run_tool(tool_name, tool_input):
    if tool_name == "str_replace_based_edit_tool":
        command = tool_input.get("command", "")
        if command == "view":
            path = tool_input.get("path", "")
            return text_editor_tool.view(path)
        elif command == "str_replace":
            path = tool_input.get("path", "")
            old_str = tool_input.get("old_str", "")
            new_str = tool_input.get("new_str", "")
            return text_editor_tool.str_replace(path, old_str, new_str)
        # ... handle other commands
```

Here `text_editor_tool` is the application's own object, which performs the file operations. A `view` request supplies a `path`. A `str_replace` request supplies three fields: `path`, `old_str` and `new_str`.

**4. Cover every command.** The code above handles only two commands. A complete implementation for this version handles all four: `view`, `str_replace`, `create` and `insert`.